**Q: I've always figured a quick "just checking in" email is a harmless way to stay on a prospect's radar. Does the outreach-composer skill in Anthropic's Small Business plugin see it that way?**

No. The outreach-composer skill's sequence patterns reference holds that a touch whose only content is "checking in" teaches the recipient to ignore the sender. A touch is one message in an outreach sequence, and the rule beneath every pattern is that each message must add something new. The reference sets out structure and cadence for four scenarios: cold outreach, warm or referral outreach, post-meeting follow-up, and re-engagement of a quiet customer. For each one it gives the number of messages, the day each goes out, the angle each takes, and a word ceiling.